**Q: Where do the icon and links for my Claude Code plugin's listing in Anthropic's directory come from?**

Anthropic's directory takes them from five string fields at the top level of the plugin's manifest, `.claude-plugin/plugin.json`:

- `icon` supplies the listing's icon.
- `documentationUrl` is the link to the plugin's documentation.
- `supportUrl` is the support link.
- `privacyPolicyUrl` points to the privacy policy.
- `termsOfServiceUrl` points to the terms of service.

None of these keys is required by the manifest itself, since `name` is its only required key. The manifest also has a separate `homepage` field for a documentation URL, but the documentation link for the directory listing is `documentationUrl`.